Late on a release night, the developer of a podcast show-notes generator retires what he believes is an unused setup for his agent's sessions. It turns out to be the live one, and he goes looking for an undo button.

Claude Managed Agents (beta) has none for this action. The call he made was ArchiveEnvironment, `POST /v1/environments/{environment_id}/archive`, and archiving an environment is terminal: no unarchive operation exists. The environment is now read-only. Episodes already being processed are safe, since existing sessions continue, but a new session cannot reference the archived environment.

To process tomorrow's episodes he needs an environment that is not archived, for example a fresh one made with CreateEnvironment (`POST /v1/environments`). Raw HTTP calls to either endpoint need the header `anthropic-beta: managed-agents-2026-04-01`, which the SDK adds for `client.beta.environments.*` calls.